An AV technician named Marco has retired a piece of equipment from a meeting room, and the script he maintains should remove its record. The Zoom Rooms API reference in the Zoom plugin of the anthropics/knowledge-work-plugins repository lists the call for this under the Zoom Rooms Devices tag. Its summary is "Delete a Zoom Room user device" and its operation ID is `deleteDevice`.

```
DELETE https://api.zoom.us/v2/rooms/{roomId}/devices/{deviceId}
```

Marco fills in two path values: `{roomId}` for the room and `{deviceId}` for the device. The path extends `GET /rooms/{roomId}/devices`, which lists Zoom Room devices under the operation ID `listZRDevices`. Scope names are set per operation, so he looks up the exact scopes on the Zoom API Hub page for `deleteDevice` before implementing it.